**JWT signatures in the Zoom Video SDK and the JWT deprecation**

Developers who rely on JWT token signatures in the Zoom Video SDK, or elsewhere outside the Marketplace app type, are not touched by Zoom's JWT deprecation. What has been deprecated is specifically the JWT app type on Zoom Marketplace. This distinction is drawn in the Zoom plugin's authentication-flows guide, which sits in the rest-api skill in Anthropic's knowledge-work-plugins GitHub repository.